A plugin gains more reach, Anthropic says, when it is easier for both individuals and organizations to connect to it. Team and Enterprise admins can connect plugins for their whole organization through auto-connect. Users can sign up or sign in with their Claude account through a feature that works alongside it, and Anthropic credits the wider reach to supporting both. That second feature, in beta as of December 16, 2026, is Sign in with Claude.